A support engineer at a consulting firm finds that her scheduling script fails without saying why. She wants failed calls to Zoom to surface the explanation that the API sends back.

The Node.js helpers in the Zoom plugin, a partner-built Claude plugin in anthropics/knowledge-work-plugins, show a pattern for this. `createMeeting`, `updateMeeting` and `getMeeting` all make their requests with `fetch` and handle failure the same way. When `response.ok` is false, the helper parses the response as JSON and throws an Error that includes the API's `error.message`. This is the block in `createMeeting`:

```javascript
if (!response.ok) {
  const error = await response.json();
  throw new Error(`Failed to create meeting: ${error.message}`);
}
```

Only the prefix changes between helpers: `updateMeeting` uses `Failed to update meeting:` and `getMeeting` uses `Failed to get meeting:`. The thrown text names the operation that failed and then gives Zoom's message.